**Q: I run Claude Security plugin scans in Claude Code often and already know what I want. Is there a faster way than clicking through the menu, and how do I follow progress?**

A: The menu can be skipped. Type the job straight after the command:

```
/claude-security scan my branch at high
```

Plain words work too, for example "run a Claude Security scan on the whole repo at medium". A scan asks you once to confirm its time and token cost, unless your request already accepts that cost. While running, it reports each stage as the stage starts, and `/workflows` shows the detail. The report is assembled when the agents are done.